**Is the model in this codebase still supported, and for how long?**

An engineer who inherits a service might find several Claude model IDs in it, `claude-opus-5-5` among them. For each one, two facts matter: where the model stands in its lifecycle, and what Anthropic has committed to about its retirement. Claude Opus 5.5, for instance, is a legacy model that is still available, with Claude Opus 5.6 suggested as the migration target. Both facts are listed for every Claude model on one Claude Platform page, "Model deprecations" (https://platform.claude.com/docs/en/about-claude/model-deprecations).